`onUserShareStatusChanged`, `onShareContentChanged` and `onShareContentSizeChanged` are share callbacks of `IZoomVideoSDKDelegate`, the C++ event interface of the Zoom Video SDK for Windows. They have the same three parameters: an `IZoomVideoSDKShareHelper*` (the screen sharing helper), an `IZoomVideoSDKUser*` and an `IZoomVideoSDKShareAction*`. A fourth share callback, `onFailedToStartShare`, drops the share action and takes only the helper and the user. The Windows API reference in the partner-built Zoom plugin of Anthropic's knowledge-work-plugins repository gives these signatures.

```cpp
virtual void onUserShareStatusChanged(IZoomVideoSDKShareHelper* pShareHelper,
                                     IZoomVideoSDKUser* pUser,
                                     IZoomVideoSDKShareAction* pShareAction) = 0;
virtual void onShareContentChanged(IZoomVideoSDKShareHelper* pShareHelper,
                                  IZoomVideoSDKUser* pUser,
                                  IZoomVideoSDKShareAction* pShareAction) = 0;
virtual void onShareContentSizeChanged(IZoomVideoSDKShareHelper* pShareHelper,
                                      IZoomVideoSDKUser* pUser,
                                      IZoomVideoSDKShareAction* pShareAction) = 0;
virtual void onFailedToStartShare(IZoomVideoSDKShareHelper* pShareHelper,
                                 IZoomVideoSDKUser* pUser) = 0;
```